In a web app that embeds Zoom meetings, three things decide AI Companion behavior: host controls, meeting settings and account settings. The partner-built Zoom plugin for Claude notes that the Zoom Web SDK follows these settings automatically and offers no direct AI Companion controls of its own. To look for AI-related settings, the app can inspect the meeting info, which is delivered to a callback by `ZoomMtg.getCurrentMeetingInfo`.

```javascript
// You can check meeting info for AI-related settings
ZoomMtg.getCurrentMeetingInfo(function(result) {
  console.log('Meeting info:', result);
});
```